Beatriz, a product researcher, downloaded her data from claude.ai and received three `.zip` files. Planning to load them one at a time, she picks the first in the import wizard of Claude Desktop on third-party (3P). The wizard answers "That doesn't look like a claude.ai export".

When a claude.ai export comes as more than one `.zip` file, all of them have to be chosen together, so Beatriz selects the three at once. The response to this message for a single-file export is similar: choose the `.zip` file of the export exactly as it was downloaded. One exception depends on the version. On Claude Desktop before 4.23118.0, the same message can appear after clicking **Import** on the **Review** step even though the export can still be valid, and the fix there is to have the app download the current Claude CLI binary and import again.